The self-hosted Claude Managed Agents download is available by request. To ask for access, contact your Anthropic account team. This is the option in which you host the Managed Agents service and its sandboxes on your own infrastructure. Members of a Claude Console organization that already has access can sign in to the Claude Console at https://platform.claude.com and switch to that organization.